Some drivers at a parking garage find their monthly pass extended twice. The logs show why: the renewal tool writes the extension, then calls an internal receipt service, and when that service refuses the call, the tool's server passes the refusal back to the agent as `403`.

The agent runs in a self-hosted Claude Managed Agents deployment, and the tool lives on an MCP server, the server that agents call with an access token. Answering `401` or `403` after a tool has begun is the mistake, because the deployment can send the request again and the tool runs a second time.

The fix is to keep those two codes for the token check that happens before any work: `401` for a missing or invalid token, and `403` for a missing scope. Any failure after the tool has started, including the receipt refusal, goes back as a tool error.